"What does X mean? I'll remember it." is the question Claude is instructed to put to the user only after two searches have failed to explain a piece of shorthand. The first search is in the `CLAUDE.md` hot cache, the short working-memory file. The second, made if the first finds nothing, is in the full glossary at `memory/glossary.md`. This order of cache, glossary and then user is the lookup flow of the memory-management skill in the productivity plugin of Anthropic's anthropics/knowledge-work-plugins repository.